An IT lead at a small game studio supports staff on Macs, Linux workstations and Windows laptops, and he asks whether one tool can confine scripts on all three. Anthropic Sandbox Runtime (srt), a beta research preview that restricts processes at the OS level, uses a different mechanism on each platform. On macOS it relies on `sandbox-exec` with custom profiles and needs no additional dependencies. On Linux it uses `bubblewrap` (bwrap) for containerization, which has to be installed along with `socat` and `ripgrep`. On Windows it uses a bundled helper, `srt-win.exe`, again with no additional dependencies, but support there is alpha and a one-time elevated `windows-install` step is required. The package itself installs with:

```bash
npm install -g @anthropic-ai/sandbox-runtime
```